If you will come back to the same material several times in the Claude apps and want it to use less of your usage limits, put it in a project. Someone writing a research paper, for example, can add all the reference materials once and ask many questions about them with fewer messages than uploading them each time would take. The saving comes from caching, which makes reused project content count less while it is still cached. Inactivity eventually expires the cache, and the next message then counts that content at full weight.